**Read-only attributes of `anthropic_beta_claude_tag_bundle_target`**

The `anthropic_beta_claude_tag_bundle_target` resource in the Anthropic Terraform provider, which represents a Bundle attached to a Slack channel or Slack workspace, exposes two read-only attributes. `created_at` is a String holding the time the Bundle was attached. `id` is a String holding the identifier of the Bundle Target, the name for the attachment itself. That identifier starts with `btgt_` and is opaque.